**Q: Do I have to assemble our firewall list for Claude Desktop on 3P by hand? And what if the app disagrees with Anthropic's published host tables?**

The app builds most of it for you. In Claude Desktop on third-party (3P), open the in-app configuration window and go to the **Egress** section. It computes the allowlist from your current settings and can export it as a text file that you hand to your firewall team.

When the exported list and the published tables differ, go by the exported list for the app version that you exported it from. The export isn't the whole job, though. Some hosts still have to be added where they apply, such as the hosts that a credential helper script calls or those that the Enterprise Admin Console requires.